An analyst testing a report assistant worries about overlapping vocabulary. The medical chapter mentions a "bug" and the engineering chapter mentions "infection vectors", so he wonders which passage Claude would be shown for a question about engineers.

The retrieval-augmented generation (RAG) example in the Claude Academy course on Claude with Google Cloud's Vertex AI covers that very case. Each chunk and the query are turned into embeddings, which are lists of numbers, and compared by cosine similarity, a score from -1 to 1 where higher means more alike. The query asking what the software engineering department did this year scores 0.983 against the Software Engineering chunk and 0.398 against the Medical Research chunk. The pipeline therefore treats the software engineering chunk as the most relevant context, and that chunk is the one placed in the prompt for Claude.